**Half our work orders just say "Fixed." What does Claude for Manufacturing's breakdown-diagnosis skill do with notes like that?**

It is told to report the coverage honestly. The skill's reference accepts that many close-out notes say nothing useful ("Fixed." "Repaired." "OK now.") and instructs Claude to state what fraction of the relevant history had usable notes. Claude is also told not to over-read a terse note into a pattern. Under the plugin's shared file absent-is-not-zero.md, an empty note is not evidence that the repair was simple. The sample wording reads: "Nine prior work orders on this asset. Four have substantive close-out notes; five say only 'repaired' or similar. The pattern below rests on those four."